Message streaming through the Messages API is available for all Claude models on each of these platforms:

- Claude API
- Amazon Bedrock
- Amazon Bedrock (`bedrock-runtime`)
- Claude Platform on AWS
- Claude Models on Google Cloud (Anthropic managed)
- Claude Models on Google Cloud (Google managed)
- Microsoft Foundry

A request turns it on with `"stream": true`, and the response arrives incrementally. One entry carries a caveat: Amazon Bedrock's `bedrock-runtime` endpoint does not stream plain server-sent events (SSE).